A platform engineer at a university writes a nightly job that creates groups for new research labs in the school's Claude Enterprise tenant. He wonders how those groups will be labeled next to the ones that the identity provider supplies.

Groups made with the Create RBAC Group endpoint of the Claude API, `POST /v1/organizations/rbac_groups`, always have the source type `"direct"`. The source type records how a group came into being, and it appears in the `source_type` field of the returned `RBACGroup` object. His job does not choose it, since the request body carries only `name`. Each lab group comes back with:

```json
"source_type": "direct"
```

The other value, `"scim"`, marks groups provisioned by the identity provider. The RBAC Groups API is limited to Claude Enterprise organizations.